# Design note: deriving credentials from a Claude Code session token

**Context.** An internal service will issue its own credentials to sessions from a Claude Code self-hosted environment, a public beta feature of Team and Enterprise plans. Sessions authenticate with the JWT in `CLAUDE_CODE_SESSION_ACCESS_TOKEN`. Four properties of that token shape the design.

**The holder is unknown.** Verification shows that Anthropic issued the token for a particular session in a particular environment, and whether a user or the organization's service identity created the session. It cannot show which process on the runner host sent the request. The value sits in an environment variable, within reach of any code Claude runs and of every tool or MCP server the session starts.

**Scope follows the session.** For that reason, a derived credential should permit what one coding session needs to do. It should not carry the full rights of the person who created the session.

**Creators come in two kinds.** The `act` claim names the creator. For a person, `act.sub` is the Anthropic user ID written as `user:<id>`, and `act.email` gives an address only if the creating surface recorded one. Sessions created by the service identity, which is how Claude Tag channel sessions start, have an `agent:` subject. The service classifies a session as user-created solely when `act.sub` begins with `user:`. An absent identity claim is not used as the signal.

**Tokens change during a session.** The default lifetime is four hours, with eight as the ceiling, and any token whose `exp` lies in the past is refused. Before expiry the runner obtains a fresh token and pushes it to the session, where subprocesses started after that point inherit it. The service therefore expects several distinct valid tokens from a single session and does not treat the token string as a stable session key.